Dmitri maintains a billing module that several teams depend on. He is curious about Claude Code but worries that it will start editing files before he knows what it has in mind. "How do I trust it with my code?" he asks a colleague.

Plan mode is the recommended answer to that question. In plan mode, Claude Code proposes exactly what it intends to change, including which files it will touch, and nothing is modified until the user approves.

To enter it, Dmitri presses Shift+Tab, which cycles through the modes, until he sees "plan". He then describes his task and reads the proposal. Because the list of affected files appears before any edit is made, he can check it against what he expected and decide whether to approve the changes to the billing module.